**Claude Community Ambassador**

A Claude Community Ambassador is a person who builds and leads the Claude Community in their own city, with support from Anthropic. The Claude Community is the group that Anthropic describes as a place where problem solvers think together. Ambassadors also host Claude Community Events, the gatherings held globally where people building with Claude meet one another.